**Q: If Claude Code is running on the remote machine, where do I approve things? And does it stop when my laptop loses the connection?**

In an SSH remote session in Claude Desktop on third-party (3P), which requires version 1.40609.0 or later, permission prompts appear in Claude Desktop on your device. The Claude Code engine waits on the host until you answer.

A lost connection doesn't have to end the work, because the engine can keep running on the host while Claude Desktop is disconnected. Where Claude Desktop passed your organization's inference credential, the process runs with it for as long as it lasts, including while Claude Desktop is closed.